**Q: I installed Anthropic's `ant` CLI with `go install`, but my shell can't find the command. What did I miss?**

Most likely your `PATH`. Installing `ant` from source needs Go 1.26.11 or later and uses this command:

```bash
go install github.com/anthropics/anthropic-cli/v2/cmd/ant@latest
```

The binary is placed in `$(go env GOPATH)/bin`. If that directory isn't already on your `PATH`, add it:

```bash
export PATH="$PATH:$(go env GOPATH)/bin"
```

Should `ant` still be missing, confirm that the install itself succeeded. Check that your Go version meets the 1.26.11 minimum and that you typed the module path exactly, including the `/v2` segment and the `cmd/ant` ending.